To check how much a team's coding sessions consume when Claude Code runs through Claude Platform on AWS, open the general usage view; no separate screen exists for it. A team that hoped to pull the figures programmatically from a purpose-built interface, or to rely on a workspace with automatic rate limits, will find neither right now. The Claude Code Analytics API and the Claude Code workspace are both currently unavailable on Claude Platform on AWS.